A client's circumstances, ages and reasons stay out of any question that Claude puts to CAIS's assistant, CAISey. So does anything taken from the meeting, the CRM or the advisor's notes. One client detail is allowed: the name of the household, person or account being asked about, written as Claude received it. This limit is the first question-writing rule in `ask-caisey.md`, part of Anthropic's Claude for Financial Advisors plugin.